**Do I need edit access to a Claude project before my Admin API key can tag it? Plenty of ours are private.**

You don't. The edit requirement applies to people in claude.ai, where only someone who can edit a project can set its tags. An Admin API key with the project tag scopes isn't held to that limit.

In the project tags beta, such a key reads and sets tags on projects across its organization, and that includes private projects. The exception is projects that return a `404` error, which the key can't read or tag. One key can therefore tag projects that you couldn't edit yourself in claude.ai.